**`"inference_geo": "us"` on an agent**

`"inference_geo": "us"`, written inside the `model` object of a Claude Managed Agents agent, pins the agent's model requests to the `us` geography:

```json
{"id": "claude-opus-5-6", "inference_geo": "us"}
```

The value has to be permitted by `allowed_inference_geos`, the workspace's allowlist of inference geographies. Managed Agents compares the pin with that list when the agent is saved, again when a session is created from the agent, and once more on every turn the session serves.